**Q: If my Claude Code PreToolUse hook returns "allow", that overrides every permission check, doesn't it?**

No. Returning `permissionDecision: "allow"` from a `PreToolUse` hook skips the interactive permission prompt, but deny and ask rules remain in force, including enterprise managed deny lists. Prompts also still apply for:

- reads from network paths
- MCP tools marked `requiresUserInteraction`
- calls to tools that an Agent SDK app marks `always_ask`, unless the permission mode approves the call
- connector tools that your organization set to `ask`, in sessions where that setting reaches Claude Code

If a call is still denied or prompted after your hook allowed it, check these rules and cases.